A human resources coordinator worries about two mistakes when sending offers for signature: an email reaching a candidate too early, and the parties signing in the wrong sequence. She wants to know what Propper, the e-signature plugin in the Claude marketplace, says about these steps. The relevant piece is the `agreement-workflows` skill, which provides shared vocabulary for agreement work. That vocabulary includes recipient roles and signing order, that is, what part each recipient plays and who signs when. It also includes the confirmation wording required before anything that emails a signer or destroys data. Her first worry falls under that requirement, because sending an offer emails a signer. Her second falls under signing order.